`isRecording()` and `isPaused()` are state helpers in `RecordingManager`, the example class from the Zoom plugin's cloud recording guide for the Zoom Video SDK for Web. Each one compares the stored `currentStatus` with two forms of the state, a plain string and the matching `RecordingStatus` value imported from `@zoom/videosdk`:

```javascript
isRecording() {
  return this.currentStatus === 'Recording' || 
         this.currentStatus === RecordingStatus.Recording;
}

isPaused() {
  return this.currentStatus === 'Paused' || 
         this.currentStatus === RecordingStatus.Paused;
}
```